Any Claude Managed Agents webhook type ending in `.deleted` announces a resource that no longer exists. There are seven: `agent.deleted`, `deployment.deleted`, `environment.deleted`, `memory_store.deleted`, `session.deleted`, `vault.deleted` and `vault_credential.deleted`. With no object left to fetch, the handler treats the event as final. In this Python example, `event` comes from `client.beta.webhooks.unwrap()` and the two helper functions are application code:

```python
data = event.data
match data.type:
    case "session.deleted":
        forget_session(data.session_id)  # no retrieve call
    case "session.status_idled":
        notify_user(client.beta.sessions.retrieve(data.session_id))
```